# Threat model: how far one Claude Tag Bundle credential reaches

Before storing a secret in a Claude Tag Bundle, which holds credentials that Claude uses to call outside services from Slack, it helps to map four kinds of exposure. Credentials can be managed through the Claude Tag API, a beta limited to Claude Enterprise organizations. The example is a key for `billing.example.com`.

**Exposure by place.** Claude uses a Bundle's credentials only where the Bundle is attached. Each Slack channel or workspace that should have them needs that attachment, so the set of attachments describes where the billing key is in play.

**Exposure by person.** Within those places, everyone who can work with Claude can have Claude use the credential. The mitigation sits at the service: issue a secret that grants just the access Claude needs.

**Exposure by request.** The credential works with every HTTP method, which means it isn't limited to reads by Claude Tag. It also spans every path on the host unless path prefixes were sent with it. An empty `path_prefixes` list on the credential object is the sign that none were.

**Exposure of the secret itself.** Claude makes an HTTPS call to the host, with a command such as `curl`. Claude Tag lets the request through and attaches the secret, or an access token that it obtained using the secret. Claude isn't handed the secret at any point in that exchange. One gap remains: the service's responses go to Claude, so a service that echoes the secret back reveals it.

| Question for the review | What to inspect |
| --- | --- |
| Where can it be used? | The Bundle's attachments |
| Who can trigger it? | Who can work with Claude in those places |
| What can it touch? | The secret's access, the hosts and the path prefixes |
| Can Claude see it? | Whether the service repeats secrets in responses |